Priya runs finance operations at a consulting firm whose staff use Claude Enterprise every day. She wants to know how much of the company's Claude spending belongs to each budget line, even when the work happens in a quick conversation or a coding session.

Anthropic addressed this need on December 11, 2026, when it announced that tags on chats and sessions were in beta. With the beta, Claude Enterprise users can label a chat, a Claude Code session, or a Cowork task with a cost code. Anthropic's example of such a code is CC-1042. Admins can then see the spend for that work by tag, so Priya's admin could view what the work labeled CC-1042 cost. The beta is limited to eligible organizations on Claude Enterprise.